Jake Hannan, Head of Data at Sigma, is quoted in Anthropic's case study on Snowflake's use of Claude. Hannan said: "Being able to access world-class AI models, all within our trusted Snowflake environment, has been instrumental in giving our team the freedom to explore AI use cases without worrying about the safety of our data."